**Does the consulted model know my system prompt and tools?**

Yes. When a Claude executor model asks a stronger model for guidance, the stronger model can read your system prompt and tool definitions, along with previous turns, tool results and whatever text the executor has produced in the turn so far. These arrive as a quoted transcript. Thinking blocks are the uncertain part: do not rely on them being seen, since a plan held only in the executor's thinking might never arrive. This is how context works for the advisor tool, in beta on the Claude API.